Will the request parameters an application sends today, and the response parameters it reads, still be there later? For the Claude API the answer depends on staying on one API version, since Anthropic keeps existing inputs and existing outputs in place within each version. Integrations that stick to documented behavior are generally not broken. The version this commitment attaches to is the value sent in the `anthropic-version` header, for example `2026-10-21`.